At https://platform.claude.com/docs/en/about-claude/model-deprecations, the Model deprecations page publishes two things for each Claude model: its lifecycle status and its retirement commitment. Coverage extends to the whole Claude lineup, so legacy models such as Claude Haiku 4.5 are included. In the case of Claude Haiku 4.5, the status is Active (legacy), and the commitment is retirement not sooner than October 15, 2026.